`startToDiagnose` begins the comprehensive diagnostics of the Zoom Probe SDK. It accepts four arguments: `jsUrl`, `wasmUrl`, `config` and `statsListener`. In this fourth step of the lifecycle described by the probe-sdk skill in the Zoom plugin for Claude, the app streams live stats and waits for the final report payload.

```js
startToDiagnose(jsUrl, wasmUrl, config, statsListener)
```